To build a scheduled export, a customer's IT works from a complete specification of fields, types, format, cadence, naming and landing path. To build a bridge in Zapier's UI, the customer works from a Zap specification giving trigger, filter, action, field mapping and destination, accompanied by an estimate of cost at their volume. For screen-level automation (RPA), the deliverable is advice against it with the specific reasons, and preferably a person does nothing. The Claude for Manufacturing custom-connector skill produces these at Tiers 7, 5 and 6 of its access ladder.